An events company wants to run a panel discussion that an audience watches, and also to bring a live feed from the venue into the session. Its Linux engineer needs to know which classes serve each direction. The Zoom Video SDK for Linux has five streaming classes, which the Zoom plugin for Claude lists in its API reference.

The venue feed corresponds to `IZoomVideoSDKIncomingLiveStreamHelper`, the class for an incoming live stream. The other four concern broadcasting. `IZoomVideoSDKBroadcastStreamingController` is the broadcast controller, and `IZoomVideoSDKBroadcastStreamingViewer` is the broadcast viewer. Two callback classes divide by media type: `IZoomVideoSDKBroadcastStreamingAudioCallback` is the broadcast audio callback, and `IZoomVideoSDKBroadcastStreamingVideoCallback` is the broadcast video callback.

The engineer looks to the controller for the side that runs the broadcast and to the viewer for the side that watches it.